**Worked example: changing an enforced IP allowlist through the Claude API**

An administrator wants to swap out the ranges in her organization's IP allowlist using the Claude API's beta IP Allowlist endpoints. She starts by reading the current state with Get IP Allowlist:

```
GET /v1/organizations/ip_allowlist
```

The response gives her the list and shows that it is enforced.

Her first attempt is to clear everything and rebuild. She sends an empty list to Replace IP Allowlist:

```
POST /v1/organizations/ip_allowlist
```

The call fails with HTTP status 400 and the error code `ip_allowlist_cannot_remove_last_range`, because an enforced list cannot be empty. She can either add a range or turn enforcement off first. The POST request cannot do the second of these, since replacing the list never switches enforcement on or off.

She tries again with the new ranges only. Replace IP Allowlist removes every range that a request omits, and one of the omitted ranges covered the machine she is working from. This time she receives HTTP status 400 with `ip_allowlist_would_lock_out`, the error for an enforced list whose new contents leave out the address the request came from. The details name that address in the string field `current_ip` (the address below is illustrative):

```json
{
  "error_code": "ip_allowlist_would_lock_out",
  "current_ip": "203.0.113.7"
}
```

For the third attempt she includes a range that covers the address in `current_ip`, which removes the cause of that error. Replace IP Allowlist applies a new list as a single atomic write.